The wording that accompanies error code `deletion_not_run` in the Compliance API covers one request only:

```text
The delete was not run, and nothing was deleted.
```

This 503 comes from deleting a project in the new projects experience or one of its files. It says that the failed call removed nothing. It says nothing about previous calls for the same project, which might have deleted some of the project's sessions or the project itself. Check the project's current state before you record it as intact.